**Scope of the Helm charts' key renewal**

The Helm charts for self-hosted Claude Managed Agents on Kubernetes renew one environment key: the one they created. Any environment key that you created yourself, for workers that you run, is outside their reach, and a `helm upgrade` leaves it to expire at the end of its 365 days. Replace such a key with the admin CLI, `cma-server-admin`. You'll find it at the top of the release archive, where it runs as `./cma-server-admin`.